**Q: We already do a lot of prospecting by hand, and I assumed the FullEnrich plugin for Claude just looks people up in one contact database. Is that how it gets emails and phone numbers?**

No, it does not rely on one database. According to FullEnrich's listing in the Claude marketplace, the plugin enriches verified emails and phone numbers via waterfall enrichment, which draws on 25+ data providers. The listing presents this as the middle step of three: you find prospects, enrich their verified emails and phone numbers, and then export the results, with CSV and JSON as the export formats. Both the provider count and the word "verified" are the listing's own claims about the plugin.